A restoration specialist looks at a digital model of an old structure and asks a simple question about one piece: how does anyone know it belonged there? Tekton, the 3D reconstruction platform that Holly Tang and Austin Burgess built at Anthropic's Claude Opus 4.8 Build Day hackathon in June 2026, is designed to answer that. Clicking any component in a Tekton model shows where the detail came from and why it was placed there. The team calls this an "evidence chain," meaning a trail that runs from source material to verified model. Tang and Burgess built Tekton for academic validation, restoration work and cultural preservation, and they started with Tang Dynasty architecture and the spire of Notre-Dame.